**Q: Could you show me the discount rate formula that the initiating-coverage skill uses, with numbers so I can follow along?**

A: Task 3 (Valuation Analysis) of the skill, in Anthropic's anthropics/financial-services repository, uses WACC, the weighted average cost of capital. E is the market value of equity, D the value of debt and V their sum:

```
WACC = (E/V × Cost of Equity) + (D/V × Cost of Debt × (1 - Tax Rate))

WACC = (90.9% × 11.35%) + (9.1% × 6.5% × (1 - 25%))
WACC = 10.32% + 0.44% = 10.76%
```

These figures are illustrative: 90.9% equity at an 11.35% cost, 9.1% debt at 6.5% pre-tax, and a 25% tax rate. The example rounds 10.76% to 10.8% for the base case.